`typ` and `aud` each have a strict expected value in a Claude Managed Agents workload authorization grant, the short-lived JWT (beta, by request) that identifies an agent. The `typ` header must be `oauth-wag+jwt`. The `aud` claim must be exactly your server's issuer, the URL that identifies your authorization server, given either as a string or as the only item in an array, as in `"aud": ["https://auth.example.com"]`.